A conference venue coordinator is asked whether a room of laptops on the guest wifi can take part in a session where cloud agents control games running locally. She expects every attendee to need some way of making a laptop reachable from outside. Agent Battle, the Claude Managed Agents workshop in Anthropic's anthropics/cwc-workshops repository, avoids that need.

Participants never create tunnels, and nothing on their laptops is exposed to the internet. Each Minecraft bot connects outbound to the event server, a service the host deploys at one public URL, and the cloud agent reaches the bot through that connection. The presenter runbook, `HOST.md`, credits this outbound design with making the event practical: "That's what makes this work on venue wifi."